**Q: Someone on my team uses Cowork from their phone, and others talk to Claude Tag in Slack. Neither runs on a laptop, so where does the Claude Compliance API put those conversations?**

Both fall under what the Compliance API calls remote sessions, meaning sessions that run in the cloud instead of on a user's machine. A Cowork session started on claude.ai web or mobile is labeled with the `product_surface` value `cowork_remote`, and a Claude Tag session started in Slack is labeled `claude_tag`. These sessions run in Anthropic-managed environments, with one variation: a Claude Tag session can run on a self-hosted runner pool instead, and the remote session endpoints still return it. List them with `GET /v1/compliance/apps/sessions/remote`. The session endpoints are available only to Claude Enterprise organizations, and coverage of some products is in beta.